Always on, on by default, and off by default are the three groups that sort Claude models by thinking behavior in the Messages API. The group tells you what a request without the `thinking` parameter does.

| Group | Behavior | Example |
| --- | --- | --- |
| Always on | Adaptive thinking, which cannot be turned off | Claude Opus 5.6 (`claude-opus-5-6`) |
| On by default | Adaptive thinking when `thinking` is omitted | Claude Haiku 5.5 (`claude-haiku-5-5`) |
| Off by default | Thinks only when `thinking` is set | Claude Opus 4.8 (`claude-opus-4-8`) |

Adaptive thinking means that Claude determines when and how much to think.